Leila runs a piano-practice planner that reads Claude's stream over plain HTTP and keeps a buffer for each part of the reply. When a part finishes, the closing event contains no text at all, and she wonders how to tell which buffer to seal.

The Claude API labels these Server-Sent Events with a number. A reply is made of content blocks, and `content_block_start`, `content_block_delta` and `content_block_stop` each carry an `index` field for their block. For the single text block of a simple reply, the value is `0`. The stop event holds only `type` and `index`:

```
event: content_block_stop
data: {"type":"content_block_stop","index":0}
```

Leila can key her buffers by `index`. She creates one on the start event, appends to it on each delta with the same number, and seals it on the matching stop event.